**Paused before it ever began**

A coffee importer's agent compares tasting notes across hundreds of lots in the background. The app's state machine allows "paused" only after "working," and it rejected a job whose first status was a pause. The session had already hit its spending cap.

That order is legitimate in Claude Managed Agents (beta). The job is a workflow run, the execution of a program the agent wrote to coordinate other agents. An idle run is a paused run, and a run starts idle when the agent starts it after the session's budget is reached. Such a run might send `workflow_run.status_idle` before any `workflow_run.status_running`, so the state machine needs a path from created directly to idle.

To get the lots moving, raise the session's budget or remove it. The run then runs, unless an interrupt paused it too, in which case the budget change alone doesn't resume it.